Attributing tokens to each model takes a per-attempt record once the Claude API's server-side fallback beta moves a refused request to another model. The response supplies entries with a type, a model, input and output token counts, and cache read and cache creation counts, as in this JSON:

```json
{
  "type": "fallback_message",
  "model": "claude-opus-4-8",
  "input_tokens": 412,
  "output_tokens": 264,
  "cache_read_input_tokens": 0,
  "cache_creation_input_tokens": 0
}
```

Counting entries doesn't count attempts, because a single attempt yields several when it runs server tools. The list is `usage.iterations`.